To write tests without network calls, a developer at an outdoor gear rental app needs a realistic fixture for the record that describes one of Claude's Slack tool sets.

That record is a Bundle object from the Claude Tag API, which is in beta and restricted to Claude Enterprise organizations. A Bundle is a named set of access with optional instructions for Claude. The object has seven fields: `type`, whose value is `"bundle"`, then `id`, `display_name`, `description`, `instructions`, `created_at` and `updated_at`.

```json
{
  "type": "bundle",
  "id": "capp_011CZkZjLP1cWxj5EtMmdgbq",
  "display_name": "Support tools",
  "description": "Issue tracker and the support runbooks repository.",
  "instructions": "Check the support runbooks before you answer a customer question.",
  "created_at": "2026-09-12T08:15:30Z",
  "updated_at": "2026-09-30T13:02:47Z"
}
```

The fixture should keep the `capp_` prefix on `id`, since Bundle IDs start with it. The human-readable name, "Support tools" here, lives in `display_name`.